A recipe app uses Claude Haiku 4.5 for some requests and Claude Sonnet 5.5 for others. Both check pantry contents through a tool, and the developer wants both to reconsider the meal plan after seeing what is in stock. The open question is which requests need a special header.

Interleaved thinking is the feature that has Claude reason between tool calls. Its beta header value is:

```text
interleaved-thinking-2025-05-14
```

The Messages API requires it for two models, Claude Haiku 4.5 and Claude Opus 4.5, and no other model is listed as needing it. On those two, the header works only alongside the deprecated extended thinking.

The app's Claude Haiku 4.5 requests therefore send the header and use extended thinking. Its Claude Sonnet 5.5 requests skip the header, since that model gets interleaved thinking by default as part of adaptive thinking.